Shoppers on a custom furniture site keep chatting while a workshop quote is being calculated. Claude has said the quote is on its way and ended its turn, and then a shopper asks about oak.

The quote is an async tool call on the Claude API, already answered with a running result. If no result is ready, send the shopper's message as usual, and the call stays running. If the quote is ready, put its late result before the text in the same message:

```json
{
  "role": "user",
  "content": [
    { "type": "tool_result", "tool_use_id": "toolu_01", "content": "Quote: $1,840 in walnut" },
    { "type": "text", "text": "Is oak an option too?" }
  ]
}
```

All `tool_result` blocks come before any text and can be in any order among themselves. On Claude Haiku 5.5, send the ready result in its own request and the shopper's text after Claude's response.